**Keeping a Managed Agents memory store under 10,000 memories**

A memory store in Claude Managed Agents holds at most 10,000 memories, and one way to stay below that cap is to have the store reorganized by an async job. The job takes the store plus between 1 and 100 transcripts of past sessions, removes duplicates, replaces what is stale and brings out insights. Its result is a separate new store, and the original is left untouched by default, so a poor result can be thrown away. The feature is Dreams, a research preview that needs access and the header `dreaming-2026-04-21`.